**Q: When Claude Sonnet 4 got its million-token window, did Anthropic mention taking long context beyond the developer platforms?**

A: Only as something it was looking into. In its August 12, 2025 announcement of 1M token context for Claude Sonnet 4, Anthropic said: "We're also exploring how to bring long context to other Claude products." The places that the announcement listed for long context, meaning support for up to 1 million tokens, were the Claude Developer Platform, Amazon Bedrock and Google Cloud's Vertex AI, all in public beta. Bringing the capability to other Claude products was described as an exploration at that time, not as a release.